**C#: is `PushMessages` enough to block a file deletion?**

*My plan is to watch the Claude tool runner's loop, and when Claude requests `delete_file`, call `runner.PushMessages(...)` with my own refusal. That cancels the delete, right?*

No, the file would still be deleted. What you describe is a take-over, meaning you send the assistant message and tool results yourself. In the C# tool runner (beta), the tool function executes even after a take-over. Python behaves the same way, and Go has no take-over at all.

For these three languages, the approval gate goes inside the tool function. In C#, check in `Run` and return a "user declined" result when approval is refused. The manual agentic loop, which is recommended for human approval, is the other route.